The author of a beekeeping journal app noticed that Claude reused text ending at block 8 although the request's only marker sat on block 12. She concluded that every block gets saved along the way, and was puzzled when a request sharing only blocks 1 through 6 reused nothing.

Prompt caching in the Claude Messages API handles writes and reads differently. A write occurs only at a breakpoint, a block marked with `cache_control`, and creates exactly one entry for the prefix ending there. A read is looser: it can match at the breakpoint or at an earlier position inside the 20-block lookback window, but only where a prior request wrote an entry. Block 8 matched because an earlier request had its breakpoint there; block 6 never had one. To make blocks 1 through 6 reusable, she marks block 6 with `"cache_control": {"type": "ephemeral"}`.